**An access log with nothing in it**

Aisha tails the access log of her MCP server while clicking Connect on claude.ai. Claude reports "Couldn't reach," and not one line appears in the log. She starts to suspect her logging is broken.

The logging is probably fine, because the request may never have been sent. claude.ai connectors run on Anthropic's infrastructure and contact an MCP server across the public internet. Before any request, Claude resolves the server's hostname and validates the addresses it gets back. If even one of them is not globally routable, Claude rejects the connection before any HTTP request leaves Anthropic's network. The result is exactly what Aisha sees: an empty log and a "Couldn't reach" message.

Her next step is to look at DNS rather than at the application. She can run `dig +short` on her hostname from a machine outside her network and confirm that every address returned is globally routable.